**`organization_role: "admin"` in Update Service Account (Claude API, beta)**

Setting `organization_role` to `admin` on the Update Service Account endpoint may require an interactive credential. An interactive credential means either a user OAuth token or a Console session. The condition holds even when the value is unchanged, that is, when the service account (a named non-human identity in the organization) already has the `admin` role and the request repeats it.

```json
{ "organization_role": "admin" }
```